**Annotated code: letting function signatures mirror Skills API paths (TypeScript)**

The Claude Platform Skills API has eight operations but only four distinct paths, and those paths use two parameters: `{id}` identifies a skill, and `{version}` identifies one of that skill's versions. A small set of TypeScript path helpers can record which calls need which values. These are plain application functions that build strings, not SDK methods.

```ts
// No parameters: Create Skill (POST), List Skills (GET)
const skillsPath = () => `/v1/skills`;

// {id}: Get Skill (GET), Delete Skill (DELETE)
const skillPath = (id: string) => `/v1/skills/${id}`;

// {id}: Create Version (POST), List Versions (GET)
const versionsPath = (id: string) => `/v1/skills/${id}/versions`;

// {id} and {version}: Get Version (GET), Delete Version (DELETE)
const versionPath = (id: string, version: string) =>
  `/v1/skills/${id}/versions/${version}`;
```

`skillsPath` takes no arguments. It serves Create Skill (`POST /v1/skills`) and List Skills (`GET /v1/skills`), the two operations whose paths are free of parameters.

The other three helpers all require `id`, because the six operations they serve each include the skill's `{id}` in the path.

`versionPath` is the only helper with a second argument. Get Version and Delete Version are the only operations that take both `{id}` and `{version}`, so code that has a version value to put in a path is making one of those two calls.

`skillPath` deserves care when paired with `DELETE`. That combination is Delete Skill, `DELETE /v1/skills/{id}`, whose path contains just the skill ID and whose target is the skill itself rather than one of its versions. Keeping `skillPath` and `versionPath` as separate functions, instead of one function with an optional `version`, means that a missing version argument is a compile error and not a change of target.